**When a Managed Agents session gets a path instead of a prompt**

A session created with Anthropic's `ant` CLI may receive the literal text `@./prompt.txt` as its system prompt override. This happens because stdin bodies don't expand `@` file references for some nullable strings nested in an object, and `agent.system` on `ant beta:sessions create` (Managed Agents, beta) is such a field. Moving the object out of stdin and into a structured flag value fixes it. The flag is `--agent`, shown here with `...` in place of the agent ID:

```sh
--agent '{type: agent_with_overrides, id: ..., system: "@./prompt.txt"}'
```